**Noise reduction in the Claude Code Security Reviewer**

The Claude Code Security Reviewer is a GitHub Action, published in the repository anthropics/claude-code-security-review, that uses Claude to analyze code changes for security vulnerabilities. One of its concerns is the false positive, a reported finding that turns out not to be a real vulnerability.

To concentrate on high-impact vulnerabilities, the tool automatically leaves out a variety of findings that are low in impact or prone to being false positives. The categories that it excludes include:

- Denial of Service vulnerabilities
- Rate limiting concerns
- Memory/CPU exhaustion issues
- Generic input validation without proven impact
- Open redirect vulnerabilities

These defaults are not fixed. A project can tune the false positive filtering as needed to match its own security goals.

The repository's README also compares the tool with traditional SAST (static application security testing) and claims four benefits. The first is contextual understanding: the README says that the reviewer grasps the semantics and intent of code, not just its patterns. The second is lower false positives, on the grounds that AI-powered analysis cuts noise by understanding when code is actually vulnerable. Third come detailed explanations, meaning a clear account of why something is a vulnerability and how to fix it. The fourth is labeled "Adaptive Learning", which the README describes as the ability to customize the reviewer with organization-specific security requirements.

A note at the top of the README recommends using the Claude Security plugin's GitHub Action instead of this action.